A fixture designer's batch of model variations stopped partway, so he ran it again. Several designs already existed from the first attempt, and he wonders whether they count in the final comparison. They do. In the claude-for-manufacturing plugin (GitHub repository anthropics/claude-plugins-official), the variant manifest contract has, from version 4, the row status `reused_existing`. It means that a variant document with the same name and parameter values already existed, from a partial batch or a re-run, and was measured rather than created again.

The `trade-study-report` skill, which consumes the manifest and scores the variants, treats a `reused_existing` row just like a `generated` one. The row's `document_ref` points to the existing document, and the skill says that the variant was reused.